**Case study: one consultant, three client workspaces**

Ines builds agents on Claude Platform for three clients, and each client's resources live in a different workspace. Her first idea was to log in once with the `ant` CLI and reach all of them. That can't work: a token minted by `ant auth login` belongs to one organization and one workspace at most, and the Claude API shows nothing from outside that workspace.

She moved to named profiles, which are stored logins kept one per workspace. For two clients she let the browser's organization and workspace picker do the choosing. The third client had sent a workspace ID, so she bound that profile directly and never saw the picker:

```sh
ant auth login --profile harbor
ant auth login --profile juniper
ant auth login --profile orchard --workspace-id wrkspc_01...
```

None of the three profiles existed beforehand, and each login created its own.

Most weeks belong to a single client. On Monday she switches the default, and plain `ant` commands use that profile from then on:

```sh
ant profile activate harbor
```

Interruptions are handled differently. When Juniper asks a quick question midweek, she picks their profile for one command and leaves the default alone. Either spelling does it:

```sh
ant --profile juniper models list
ANTHROPIC_PROFILE=juniper ant models list
```

One habit came from experience. A login that names a profile also makes it the active one, so after signing in to `orchard` she runs `ant profile activate harbor` again before resuming Harbor's work.